A ski resort's mobile backend, written in C#, turns lift sensor readings into short morning snow reports. So far the developer has been assembling HTTP requests to Claude by hand and parsing the JSON replies with custom classes, and she would like to delete that plumbing.

The Anthropic C# SDK does this job: it gives C# applications convenient access to the Claude API, and it also comes with `IChatClient` integration for .NET. It is distributed on NuGet under the package name `Anthropic`, so one command in the project folder adds it:

```bash
dotnet add package Anthropic
```

Before running it, she checks compatibility. The library's requirement is .NET Standard 2.0 or later, so her backend has to run on a .NET version that meets that level.